`sk-ant-oat01-...` is the form of the short-lived access token that Anthropic returns from a Workload Identity Federation exchange. The token acts on behalf of the service account (a named, non-human identity in your organization) that the federation rule targets. Anthropic issues it only after verifying the submitted JWT in two respects: against the issuer's JWKS, the public keys used to check JWT signatures, and against the match conditions of the rule. The SDK then sends this token on Claude API requests.